The C2SP tlog-tiles format is the standard that Anthropic's Access Transparency log (beta, Compliance API) follows. It is an open specification that serves a transparency log as signed checkpoints plus static, cacheable tiles containing hashes and entries. Clients fetch the hashes and compute every proof themselves. Since the log of Access Transparency events conforms to it, tooling built for that standard can parse the log's checkpoints, tiles, and proofs.